The CTO of an online eyewear shop is wary of sample projects. The last one he adopted worked with a single hosting setup, and he has not yet decided how much of his new store assistant the company should run itself.

The open-source blueprint in Anthropic's commerce agent guide avoids that problem, because it runs on all three paths for building with Claude. It runs on Claude Managed Agents, where Anthropic hosts the agent loop, tool execution and runtime. It runs on the Claude Agent SDK, which provides the loop and tool execution in a process the developer operates. It also runs on the Messages API, where the developer writes the loop and runs tools and infrastructure. The blueprint is for shopping and merchant agents, so he can adopt it whichever path the eyewear shop picks.